# How to enable multiagent features on a Claude Managed Agents agent

Multiagent orchestration (beta, header `managed-agents-2026-04-01`) is configured on the agent, in a block of its definition named `multiagent`. Follow these steps.

1. **Check the platform.** On Amazon Bedrock the block accepts only the `coordinator` type. The `multiagent_20261001` type used below cannot be used there, and advisor models are unavailable too.

2. **Add the block with its `type`.**

   ```json
   {
     "multiagent": { "type": "multiagent_20261001" }
   }
   ```

   This type lets one agent use three approaches together: subagents (agents it delegates tasks to), dynamic workflows (programs it writes to run many agents in the background), and an advisor (a model it consults for guidance). Each of the three can be turned on or off.

3. **Know what the defaults grant.** The short block above already leaves `subagents` and `workflows` enabled. Both of them also start with `inline_agents` enabled. That setting covers agents that the agent, or a workflow, defines itself.

4. **Narrow the options if needed.** Deciding which approaches the agent may use is your job. You can also limit it to agents that you list.

5. **Guide the timing in the system prompt.** The configuration says what is allowed, while the agent determines when to use it. Write an instruction that says when to start a workflow run, which is a background execution of a workflow. For example:

   ```text
   Use a workflow run when a request covers many files or
   splits into parts that can be done in parallel.
   ```